L'Oréal selected Claude through rigorous auto-evaluation testing, according to Anthropic's "The Enterprise AI Transformation Guide for Retail." The guide says the testing demonstrated superiority across multiple use cases, particularly for complex analytical tasks. The beauty company had needed AI capable of math, coding and SQL generation while maintaining the accuracy that is critical for building user trust.